**Review comments on a Claude Managed Agents proposal**

A colleague's proposal for a Claude Managed Agents (beta) deployment on the Claude API compares the cloud environment, where Anthropic runs the agent's sandbox, with a self-hosted sandbox, where a worker program on our machines executes bash and file tool calls. Four statements need correcting.

> "We should self-host the sandbox because it's the more capable option."

Capability isn't the criterion. A self-hosted sandbox suits three situations: data that can't leave the network, internal services with no public route, and tools that must run under an organization's own compliance and audit controls on hosts it configures, logs and audits. The proposal names none of them.

> "With a self-hosted sandbox, Anthropic sees nothing."

Only the sandbox's files and processes remain on the worker. Conversation history, tool results, skills and memory stores reach Anthropic regardless. A cloud environment adds the sandbox's files and state to that list.

> "Memory stores will move to a different directory."

The location is `/mnt/memory/` either way. The difference is who puts the store there: Anthropic mounts it in a cloud environment, whereas a self-hosted sandbox downloads it and the worker syncs it.

> "Self-hosting the sandbox stores session history on our servers."

That describes a different offering, self-hosted Claude Managed Agents, in which the customer runs the full service and keeps agents, sessions and session history on its own infrastructure. Even there, model requests by default carry the conversation history and tool results to Anthropic. Access goes through the Anthropic account team.